**In what order does /chronology look for documents in matter mode, and what happens if it doesn't find much?**

Step 1 of the claude-for-legal `/chronology` skill sets this order for `--matter` mode. User-provided paths from the session come first, such as file paths, drive links and email exports. Next is the default matter folder, taken from the pattern in the plugin's CLAUDE.md and expanded for the matter's slug, for example `G:/Legal/Matters/acme-v-us-2026`. Third are the declared sources in the `Document storage` table of CLAUDE.md, filtered to those the matter might touch. If the sources look thin, Claude is told to prompt: "I can build from what I have, but the chronology will be incomplete. Anything else to point me at? Key emails, contracts, internal memos, production letters?"